**No SDK in our stack, only raw HTTP. What headers bill a linked customer on the Claude API?**

One header does the work. In Claude Platform Linked billing (Claude Platform OAuth, beta), you send the customer's OAuth access token as a bearer token, in place of your operator service account's credential:

```http
Authorization: Bearer <customer access token>
```

Leave out `x-api-key`; it shouldn't be on these requests. For `/v1/messages` and `/v1/chat/completions`, the access token alone causes the customer to be billed. You need neither the `anthropic-user-profile-id` header nor `billing_policy` on those two endpoints when the customer's token is the credential.